Whether several products fit together under a given figure depends on their combined price, so the shopping agent in Anthropic's commerce-agents repository is told to total the prices before making that claim. A total above the figure has two consequences: the agent states the total, and it offers no chip for the bundle that the total excludes. The skill that gives this rule is `search-discovery`.